`canonicalModel` and `provider` are two string keys of `ModelUsage`, the per-model entry type inside `ResultMessage.model_usage` in the Python Agent SDK. `canonicalModel` is the canonical model ID used for the pricing lookup. It may differ from the raw model string that the entry is keyed by, such as a provider-specific ID or an alias. `provider` names the API provider that served the model, such as `firstParty`, `bedrock`, `vertex`, `foundry`, `anthropicAws`, `mantle` or `gateway`. Neither key is always present.